**Q: My vault reports purge protection as `null`. Can I switch it on just for the Claude encryption key setup and switch it off later?**

You have to turn it on, but you can't undo that. An Azure Key Vault used for Claude customer-managed encryption keys (CMEK) must have `enablePurgeProtection` set to `true`. A value of `false` or `null` means you need to enable purge protection first, and once it's enabled it can't be turned off again.

The vault must also use role-based access control (RBAC) authorization, which means `enableRbacAuthorization` is `true`. Check both in the Azure CLI or Cloud Shell:

```bash
az keyvault show --name <your-vault-name> \
  --query "{rbac:properties.enableRbacAuthorization, purge:properties.enablePurgeProtection}"
```

Both `rbac` and `purge` must come back as `true`.